Editors at a crossword publisher notice that their clue-checking agent has started accepting abbreviations that house style forbids. Somewhere in the past month the style notes that it keeps between runs were rewritten, and nobody saved a backup.

If those notes are held in a Claude Managed Agents memory store (public beta), the history already exists. A store contains memories, which are small text files, and each time one is created, modified or deleted the platform records an immutable memory version with a `memver_...` ID. The series of versions is an audit trail, so the developer can trace the change in which the abbreviation rule disappeared. Versions also support point-in-time rollback, which brings the notes back to an earlier good state. A third use is redaction of a particular version, the required follow-up to deleting a memory when a secret such as an API key was written by mistake.